A CAD document that is not open in front of the person running a skill cannot be reached by Claude for Manufacturing. Two limits explain this: the plugin's CAD connection has no way to fetch a document from a server, and it cannot operate through the web client. What it offers is live modeling and command-based operations on the design open at that moment in the desktop app. This describes the plugin's Fusion backend, as documented in `cad-adapter.md`.